**The `references/` folder of a skill**

`references/` holds documentation that Claude should consult while working, according to the skill-creator skill in Anthropic's financial-services repository. Its listed use cases are database schemas, API documentation, domain knowledge, company policies and detailed workflow guides, with examples such as `references/finance.md` for financial schemas and `references/api_docs.md` for API specifications. These files are loaded only when Claude determines they are needed, which keeps SKILL.md, the skill's required main file, lean. For large files of more than 10k words, the best practice is to include grep search patterns in SKILL.md.